On weekends, a developer prototypes a meeting-minutes assistant against the Claude API, where the minutes fill the screen steadily as Claude writes them into a `file_minutes` tool. Her employer accesses Claude through Microsoft Foundry, so she plans a fake typing animation in case the live effect is missing there.

She can drop the animation. The effect comes from fine-grained tool streaming, which sends a tool's input as Claude generates it, without server-side buffering or JSON validation. Both Microsoft Foundry and the Claude API support it with the Messages API, on all models.

The setup is to add `"eager_input_streaming": true` to the user-defined tool and enable streaming on the request. Fragments arrive as `input_json_delta` events carrying `partial_json` strings. She should concatenate them, parse on `content_block_stop`, and handle failure, since the result may be invalid JSON or truncated by a `max_tokens` stop.